**`--trust-workspace` version requirement**

`--trust-workspace` on `claude ultrareview` depends on the Claude Code version: before v2.1.309, the subcommand didn't accept it. The flag trusts a folder for a single run, which lets a script or CI job start a review in a folder that hasn't been trusted. Use it only for code you trust, since git and Claude Code can then run programs named in the folder's git configuration and project settings.